**Token counting in the Claude API**

Claude models measure requests in tokens, the pieces into which a model splits text. A request with too many tokens for the model fails, and a longer request costs more than a shorter one. Token counting is the Claude API feature that tells an app how many input tokens a request contains before the app sends it.

The feature matters most when an app can't predict how long a request will be. Consider an app that summarizes whatever PDF a person uploads. One upload is a two-page memo and the next is a 500-page manual. If the app doesn't count tokens, it finds out that the manual is too long only when the request fails. It also sends every PDF that happens to fit the model, however much that summary costs. By counting first, the app can stop a request that won't fit or that would cost more than one summary should.

Counting takes a single API call, `client.messages.count_tokens()`. It accepts the same `model` and `messages` as the request you intend to send, and it returns the number of input tokens in that request. In Python:

```python
# messages holds the user's PDF plus "Please summarize this document."
count = client.messages.count_tokens(model="claude-opus-5-5", messages=messages)
print(count.input_tokens)
```

The returned number describes the whole request. It includes the system prompt, the messages along with the files in them, and any tools. For the summarizing app, that means the PDF and the line asking for a summary are counted together.